**Briefing: why Pensive built most of its features on Claude**

*Company.* Pensive makes AI teaching assistants for university courses, including automated grading and an AI tutor.

*Decision.* Pensive evaluated multiple AI models and settled on Claude for the majority of its product features. The basis for the choice was performance in educational contexts. Co-founder Yoonseok Yang summarized it this way: "Claude is consistently the most accurate and reliable model in quality and cost."

*Accuracy figures.* Pensive's Claude case study reported these gains by model version:

- Switching to Claude 3.5 Sonnet raised grading accuracy by 20%.
- The same switch raised accuracy in converting PDFs to interactive worksheets by 15%. Pensive uses those worksheets to build an accurate AI tutoring experience. The case study's list of headline results gives the Claude 3.5 Sonnet gain as 15-20% higher accuracy.
- Claude 3.7 Sonnet added a further 5% accuracy improvement.

*Instruction following.* Accuracy was only part of the case. Yang said, "Claude models follow instructions better than other models," a remark about Claude models generally and not about one version. The case study calls this capability essential for maintaining academic integrity, because Pensive has to enforce educational policies, for example requiring students to show their work before they receive help.

*Reported outcomes.* The case study lists grading time cut in half, a feedback cycle 60x faster (grading in minutes where it had taken days), a 7% increase in midterm scores in large intro CS courses, and five times as many student questions during discussion sections.